**Remembering approvals per site in the browser toolset**

Code that caches a person's approval by site must prompt again whenever it cannot tell which site the tab shows: no URL at all, or one without a host, such as `about:blank` or a browser error page. In the Anthropic Python SDK's `browser_toolset_20260801` (on `client.beta.messages`), the `confirm` callback reads the site from `context.tab_url`. That value comes from the driver's most recent report and can be stale, while the approved action executes on whatever the tab displays later. `None`, seen on the first call or for an unlisted tab, signals "unknown" and does not signal "blank".

```py
host = urlsplit(context.tab_url).hostname if context.tab_url else None
if host is None:
    return ask_user(f"Allow {context.member} on an unknown page?")  # your own prompt
```